**The Claude Code skill for picking research problems: what's it based on?**

You mean Scientific Problem Selection, part of the Life Sciences Marketplace in the anthropics/life-sciences repository. It draws on Fischbach & Walsh's methodology from Cell (2024). The README calls it a "Systematic framework for scientific problem selection and strategic research decisions." As a skill, it is a domain-specific workflow that extends Claude's expertise, and you install it by its plugin ID, `scientific-problem-selection@life-sciences`, once the marketplace has been added to Claude Code:

```bash
/plugin marketplace add anthropics/life-sciences
/plugin install scientific-problem-selection@life-sciences
```